A wedding-planning assistant had reserved the florist and the caterer when its connection dropped. The developer's recovery code started over from the couple's first message, which risked reserving both vendors a second time. Looping over the old runner object again did not work either.

A consumed tool runner in the TypeScript SDK cannot be iterated again, so a retry has to build a new one. The starting point is `runner.params`, which holds the conversation so far:

```typescript
let runner = client.beta.messages.toolRunner({
  model: "claude-opus-5-6",
  max_tokens: 64000,
  tools: [reserveVendor],
  messages,
  stream: true,
});

// in the catch block
runner = client.beta.messages.toolRunner({ ...runner.params });
```

The failed turn was never appended to that conversation, so only that turn is re-issued and completed tool calls are not re-run. This retry suits a dropped connection or unparseable tool input. An `Anthropic.APIError` is rethrown, and consecutive failures are capped.